Reusing a connection that just failed, or working through idle connections one by one after they stop answering, is what Claude Code's self-hosted runners moved away from in release 2.1.317. A 5xx response now leads both the runner's following poll and a runner session to start fresh connections, with 501 and 529 excluded from this rule. An unanswered heartbeat likewise prompts a session to open new connections.